**Where saved logins for Claude's browser tasks work**

Saved logins for Claude's browser tasks work in the cloud browser, which is itself labeled beta. According to Anthropic's Claude changelog entry of Dec 18, 2026, the supported platforms are web, Mac, and iOS, and the feature is available in both Claude and Claude Duet. A saved login is one that the user stores once so that the cloud browser can sign in to the same site on later visits.